Technical documents, credit agreements and legal documents are the three kinds of material for which users of one knowledge work platform tend to select Claude. The preference is especially marked when a question is nuanced and the answer has to be detailed and descriptive. This account comes from Product Manager Divya Mehta, describing how customers of Hebbia use the model choice that the platform gives them.